**Q: I've been wiring up Zoom's TSP endpoints for individual users, and I figured one read scope would handle both getting a user's TSP account and listing them all. Does it?**

They are listed separately. The granular OAuth scopes reference in the partner-built Zoom plugin (anthropics/knowledge-work-plugins) gives `tsp:read:tsp_account` for getting a user's TSP account and `tsp:read:list_tsp_accounts` for listing a user's TSP accounts. The full set for a user's TSP accounts is:

- Add: `tsp:write:tsp_account`
- Get: `tsp:read:tsp_account`
- Update: `tsp:update:tsp_account`
- Delete: `tsp:delete:tsp_account`
- List: `tsp:read:list_tsp_accounts`

All five also have an `:admin` variant and a `:master` variant, such as `tsp:write:tsp_account:admin` and `tsp:read:list_tsp_accounts:master`.